**Would more permissions stop Security Center from rejecting my comment?**

*Refused save on an attestation, apparently over the comment text. I'm on Can manage. Should I ask for Owner access?*

A higher role won't change the outcome. The Security posture page in claude.ai, headed **Security Center**, can refuse to save an attestation because of its comment, and role has no effect on these refusals. They apply to an Owner just as they apply to you. **Can manage**, the setting in your custom role's **Security posture** row, already lets you attest. Of the page's four abilities (see, attest, clear, turn off and on), **Owner access** would add only the last. Since the refusal stems from the comment, the comment is the thing to look at.